**What carries over from our `bedrock-mantle` code when we add Claude Managed Agents on Amazon Bedrock? Hoping it's most of it!**

The packages carry over, but the client and the model IDs do not. The SDK packages you install for Claude in Amazon Bedrock (`bedrock-mantle`) also include the client for Claude Managed Agents, so install the latest SDK version or upgrade your existing install with your package manager.

Claude Managed Agents, which is in beta on Amazon Bedrock, is called through a different client from the `bedrock-mantle` one. In Python that client is `AnthropicBedrock`. The `bedrock-mantle` model IDs don't work with Claude Managed Agents, and neither do its bearer tokens. An agent's `model` takes an inference profile ID such as `us.anthropic.claude-sonnet-5-5` in a US region.